**Q: As I understand it, the MCP Enterprise IG designs the protocol changes for enterprise single sign-on and token exchange. Correct?**

Not quite. The Model Context Protocol (MCP) Enterprise Interest Group (IG) does not propose changes to the auth protocol, and overlapping directly with the Authorization IG's specification work is out of scope for it. Its job is to gather enterprise auth requirements and hand them to the Authorization IG as input. Those requirements cover identity provider (IdP) integration, On-Behalf-Of (OBO) token exchange flows and Rich Authorization Requests (RAR). Bring an enterprise auth need to the Enterprise IG as a requirement; the specification work that it feeds belongs to the Authorization IG.